**Adding mTLS paths without replacing Claude Desktop's policy on 3P**

A device's first Claude Code managed settings can replace the policy of Claude Desktop on third-party (3P), sandbox included. This matters when a gateway requires mutual TLS (mTLS), since the absolute PEM paths are added under `env` in those settings and affect all users of the device. A macOS example, stored in `/Library/Application Support/ClaudeCode/managed-settings.json`:

```json
{
  "env": {
    "CLAUDE_CODE_CLIENT_CERT": "/path/to/client-cert.pem",
    "CLAUDE_CODE_CLIENT_KEY": "/path/to/client-key.pem"
  },
  "parentSettingsBehavior": "merge"
}
```

The key that guards against the replacement is `parentSettingsBehavior`. First-time settings need it, while a device that already has managed settings keeps that key unchanged.